Every morning Tomás, a backend developer, scrolls through yesterday's activity to piece together what to say at the team's daily check-in. When an outage hits, he also improvises the sorting of the problem, the updates and the write-up afterwards.

Two skills in the Engineering plugin for Claude Cowork cover these jobs. The `/standup` skill generates a standup update from recent activity. The `/incident-response` skill runs an incident response workflow in which it triages, communicates and writes the postmortem. Tomás adds the Engineering plugin and then runs whichever skill matches the moment in Cowork:

```
/standup
```

```
/incident-response
```

If an admin manages plugins at his company, the Engineering plugin might not be available to him yet.